Some problems with Claude Models on Google Cloud (Anthropic managed) have nothing to do with the models. A finance lead may question a bill, a new engineer may be unable to get access, or an administrator may need help with the company's Google Cloud account. Anthropic runs the Claude API in this offering, but these three areas (billing, access, and the account) sit on the Google Cloud side. The channel that covers them is Google Cloud Support, available at https://cloud.google.com/support.